For production, the Meeting SDK Bot (Linux) guide in the Zoom plugin for Claude recommends taking a bot's retry settings from environment variables. Four are read, and any variable that is absent leaves its default in place. The function that does this is `loadConfig()`:

```cpp
BotConfig loadConfig() {
    BotConfig cfg;
    const char* env;
    if ((env = getenv("BOT_JOIN_RETRY_ATTEMPTS"))) {
        cfg.join_retry_attempts = atoi(env);
    }
    if ((env = getenv("BOT_JOIN_RETRY_INTERVAL_MS"))) {
        cfg.join_retry_interval_ms = atoi(env);
    }
    if ((env = getenv("BOT_RECONNECT_MAX_ATTEMPTS"))) {
        cfg.reconnect_max_attempts = atoi(env);
    }
    if ((env = getenv("BOT_RECONNECT_BASE_DELAY_MS"))) {
        cfg.reconnect_base_delay_ms = atoi(env);
    }
    return cfg;
}
```